A museum's gallery guide looks up catalog entries in its own database, and curators want each answer to show which entry it came from. The developer has been tagging passages with bracketed numbers and matching them afterward with a regular expression.

Search results on Claude Platform are built for this. They are content blocks that hold the developer's own search results, each with a source and a title, so Claude can cite them the same way it cites web search results. The app runs its database query, places the matching entries in these blocks, and sends them with the visitor's question.

The similarly named tool search tool does another job. It lets Claude search the developer's tool catalog and load only the tool definitions it needs, which would matter if the guide had many tools for tickets, maps and tours.